The release pipeline at a ski-rental chain runs Terraform once per merged pull request. With the season finished, a developer opens a single pull request that deletes the block for the lift-shop Slack channel, expecting Claude's setup there to disappear in one run.

It needs two runs. The `anthropic_beta_claude_tag_slack_channel` resource in Anthropic's Terraform provider, which calls the Claude Tag API (beta, Claude Enterprise organizations only), has deletion protection. The developer splits the work:

1. Set `deletion_protection = false` on the resource and, in most cases, turn Claude off with `enabled = false` in `settings`. Run `terraform apply`. With a restricted compliance configuration, leave `enabled` unchanged.
2. Delete the resource block and run `terraform apply` again.

The second apply removes the channel from Claude Tag permanently and deletes its settings, sessions and memory. Between the two, check the channel in claude.ai and export any transcripts that must be kept.